**My console shows CORS failures for log-external-gateway.zoom.us while my Zoom Video SDK call works fine. A colleague says I can ignore them. True?**

Your colleague is right. According to the Zoom plugin's Video SDK for Web reference in anthropics/knowledge-work-plugins, CORS errors to `log-external-gateway.zoom.us` are harmless. They are caused by COOP/COEP headers (`Cross-Origin-Opener-Policy` and `Cross-Origin-Embedder-Policy`) blocking telemetry requests, and they don't affect SDK functionality. The message that can be safely ignored looks like this:

```
Access to fetch at 'https://log-external-gateway.zoom.us/...' has been blocked by CORS policy
```

That reassurance covers the telemetry host specifically. A CORS error on your own signature endpoint is a separate problem, caused by an HTTPS frontend calling an HTTP backend or a different origin, and it needs its own fix.